The sample citations in the earnings-analysis skill (earnings-reviewer agent plugin, Anthropic's financial-services repository) use numbered footnotes in which document names are hyperlinked. A beat/miss figure cites the consensus provider with its as-of date and the dated earnings release. A guidance change cites the earnings call by date and speaker's remarks, plus the earlier call that gave the prior guidance. A key metric cites a 10-Q page and an investor presentation slide. The beat/miss example reads:

```
Revenue of $2.45B beat consensus of $2.39B by $60M (2.5%)¹

¹ Bloomberg consensus as of market close November 6, 2024; Company earnings release November 7, 2024
```